Where may a rule mint tokens? For a Workload Identity Federation (WIF) federation rule on Claude Platform, the first answer is given when the rule is created, since the Admin API requires `workspace_id` (enabling the rule in that workspace) or `applies_to_all_workspaces: true` in the request. If the answer changes later, workspaces are read with `GET`, added with `POST` and taken away with `DELETE` on a specific `{workspace_id}`. All three go through the rule's `workspaces` subresource:

```
/v1/organizations/federation_rules/{rule_id}/workspaces
/v1/organizations/federation_rules/{rule_id}/workspaces/{workspace_id}
```